**Q: NodePort for exposing a production service externally: is that what the enterprise-devops Kubernetes skill recommends?**

No. The Kubernetes Operations skill in the `enterprise-devops` sample, from the plugin-dev plugin's advanced plugin example (`anthropics/claude-plugins-official`), lists NodePort for external access in non-production settings. For external access in production it lists the LoadBalancer Service type. The third type, ClusterIP, is for internal communication.

HTTP/HTTPS routing is covered separately, under Ingress. According to the skill, Ingress provides path-based routing, host-based routing, TLS termination and load balancing.